**Question:** Sales wants to sign an account that isn't eligible for Enterprise Frontier Safeguards. Can their requests just share the EFS workspace we already run?

**Answer:** They need a workspace of their own kind. Before serving a customer who isn't eligible for Enterprise Frontier Safeguards (EFS), create a separate Claude Platform workspace with EFS off and Human Review on. Human Review is an Anthropic team's review of what safety monitoring finds.

Check storage as well. In that non-EFS workspace, models that require 30-day data retention need the **Anthropic managed** card, which is the Claude Console's option for storage that Anthropic runs. This setup step is otherwise optional, but it has to be done before you start serving an ineligible customer.